`CLAUDE_CODE_ENABLE_TODO_TOOLS`, set to `"1"` in the `env` option of the Python Agent SDK, opts a session in to the task-tracking tools on models where Claude Code doesn't provide them by default. In Claude Code v2.1.268 and later, only Claude Opus 4.7, Claude Sonnet 4.6, Claude Haiku 4.5 and earlier models have the tools without an opt-in. A progress tracker passes the variable to `query()` together with a limit of 20 turns and the `acceptEdits` permission mode:

```python
options=ClaudeAgentOptions(
    max_turns=20,
    permission_mode="acceptEdits",
    env={"CLAUDE_CODE_ENABLE_TODO_TOOLS": "1"},
)
```

In Python, `env` is merged on top of the inherited environment.